Brightdeck, a Claude marketplace plugin for PowerPoint-compatible presentations, includes four tools for exporting and retrieving decks. Two are export tools, one named for each of the plugin's download formats, PowerPoint (.pptx) and PDF. The other two are named for getting a presentation and for listing presentations:

```
deck_export_pptx_url
deck_export_pdf_url
deck_get_presentation
deck_list_presentations
```